Reviewing a pull request for a library catalog assistant, an engineer sees two functions, `connect_bucket()` and `disable_review()`, called one after the other. The author's goal is to hook up a city library system's own bucket to the Claude Platform workspace that already serves it.

The two functions should become one call. To turn on Enterprise Frontier Safeguards (EFS) in a linked workspace, which is a workspace tied to one customer's user profile, a single Admin API request both attaches the bucket and turns off Anthropic Human Review. The credential must be one that can attach storage.

That same request sets `transcripts_storage` to the same bucket as `safeguards_storage`, and it can also attach the library's key if the library uses one. Should it return `baa_confirmation_required`, create a new linked workspace in the Claude Console instead. None of this applies on Legacy zero data retention (Legacy ZDR), where EFS can't be turned on.